**When auto mode blocks routine internal work**

In Claude Code's auto mode, a classifier decides what is blocked and what is allowed, and it may stop ordinary operations on an organization's own infrastructure. The remedy is to describe the repos, buckets and domains that the organization trusts, so those everyday internal tasks can proceed. The setting that carries such descriptions, and any other custom rules for what the classifier should block or allow, is `autoMode`.